**Channel recaps in Claude Tag**

A channel recap in Claude Tag is a catch-up that Claude writes from the messages in a Slack channel, with no connection to an outside tool required. It suits a campaign channel during a launch, when decisions, status updates and copy changes pile up faster than anyone can read them. Give the request a time window:

```text
@Claude catch me up on this channel since Monday: what got decided, what's still open, and anything waiting on marketing.
```

The window bounds the recap, so it returns in a shape that you can check.